**The sample advisor loop has `NUDGE_TURN = 2` but compares against `NUDGE_TURN - 1`. Off-by-one bug?**

The subtraction is deliberate. In Anthropic's Python example for the beta advisor tool, `NUDGE_TURN` names the assistant turn that the reminder must come *before*. To be present when turn 2 is generated, the message has to be appended once turn 1 has finished:

```python
NUDGE_TURN = 2  # inject before this assistant turn if no advisor call yet

# inside the loop, after appending tool results; turn starts at 1
if turn == NUDGE_TURN - 1 and not advisor_called:
    messages.append({"role": "user", "content": NUDGE_TEXT})
```

Here `advisor_called` records whether the executor (the model doing the task) has already consulted the advisor model, and `NUDGE_TEXT` holds the reminder. At the default of 2, it typically arrives after the executor has oriented on the task but before it has committed to an approach.